# Design note: delivering one custom Agent Skill to three products

Our team has written a custom Agent Skill, a directory with a `SKILL.md` file and helper scripts, and wants it in Claude Code, claude.ai and our Claude API service. Each product receives custom Skills in its own way.

**Claude Code.** Delivery is a matter of file placement. The directory goes in `.claude/skills/` to serve a project, or in `~/.claude/skills/` for one developer's personal use. Claude finds it and applies it automatically, with no upload to any API.

**claude.ai.** Here the Skill is uploaded as a zip file. Whoever uploads it needs a Pro, Max, Ultra, Team or Enterprise plan, and code execution has to be turned on.

**Claude API.** We create and upload the Skill with the Skills API, using the `/v1/skills` endpoints.

**Constraint on the scripts.** API Skills run in a sandboxed container that cannot reach the network and does not permit installing packages while running. We will therefore write the helper scripts so that they make no network calls and install nothing. Reference data that they need can be bundled in the Skill directory.

**Future targets.** Skills also work with Claude Managed Agents, where they are attached in the agent's `skills` array or loaded from a GitHub repository mounted on the session. If we move the service to a cloud platform that offers Skills, the Claude API behavior applies there too, apart from exceptions in sharing scope and platform availability that we would review first.